Whether to keep or delete an environment's Secret after a failed `helm upgrade` of self-hosted Claude Managed Agents on Kubernetes depends on one log message. The environment Job checks each environment's key against the database, and most errors it could print call for leaving the Secret alone and fixing the reported problem. The exception is `Secret {namespace}/{name} records key {key}`. On that message, delete the named Secret and run the server's `helm upgrade` once more, which brings it back with a new key:

```bash
kubectl -n <namespace> delete secret <name>
```